**Why did the answer stop short, and what did it use?**

A financial modeler says that Claude's reply in Excel ended abruptly. The developer supporting her team wants the token usage of that call and an identifier to give support.

The `agent.stream` span holds both. Office agents send it to a custom OpenTelemetry collector (Claude Enterprise, or direct provider deployments on Amazon Bedrock, Google Vertex AI or a gateway). One is emitted per API call to Claude, as a child of the turn's root `agent.query` span, with SpanKind CLIENT. It carries:

- `model` and `max_tokens` (maximum output tokens requested)
- `agent.message_count`, the messages in the conversation at stream start
- `input_tokens` and `output_tokens`, as billed
- `cache_read_tokens` and `cache_creation_tokens`, omitted when the provider's response lacks them
- `stop_reason`, such as `end_turn`, `tool_use` or `max_tokens`
- `request_id`, the Anthropic API request-id header

He checks whether `stop_reason` is `max_tokens` and uses `request_id` for support correlation.